The `java` component is one of two items that the Claude marketplace listing for MSApps Java LSP shows under "What's included". It is marked "Runs on your computer", meaning that it runs on the user's own machine. The other included item is the `java-lsp` skill, which Claude is told to use when it needs semantic intelligence on Java source.